**Q: Can a Claude Code mod switch or rewind the conversation itself? And can it block the user's `/clear`?**

Both became possible in Claude Code 2.1.333 (November 30, 2026). The release added `$.session.load`, which lets a mod resume, clear, branch or rewind the conversation. It works between turns.

It also added a `session.load` event for `/resume`, `/clear`, `/branch` and `/rewind`, and a mod can veto that event. A veto is how a mod would stop a `/clear`.

One side effect matters for existing mods: hooks on `*` or `session.*` began hearing `session.load`. If your mod has such a wildcard hook, make sure it handles the additional event sensibly.